**Context editing as the safe way to clear sent tool results (beta)**

Context editing lets a Claude API request clear old tool results, along with any images they contain. Send `context_management` with an edit of type `clear_tool_uses_20250919` and the beta header `context-management-2025-06-27`. It matters on models with preserved thinking, because application code that clears, shortens or re-encodes a tool result or image it already sent makes the thinking after that item invalid. Shortening and downscaling by the application are fine before an item's first send.